The Klue plugin in the Claude marketplace is described by its listing as "Competitive research for Klue." It offers sellers grounded guidance across six areas: competitors, positioning, objections, win/loss, buyer feedback and deals. The plugin also includes a connection to Klue's MCP.